**Q: Updating our error handling for the Claude API in TypeScript. Which SDK versions added the error codes about MCP servers, media URLs and schema compilation?**

They came in two December 2026 releases of the Anthropic TypeScript SDK. Version 1.23.0 (2026-12-18) added three codes:

- `organization_mcp_servers_disabled`
- `organization_media_urls_disabled`
- `schema_compilation_rate_limit_exceeded`

The fourth, `mcp_server_name_invalid`, had arrived four days earlier in version 1.21.0 (2026-12-14). MCP in these names is the Model Context Protocol. Version 1.23.0 is the first release that includes all four additions, since 1.21.0 and 1.22.0 predate the two `organization_` codes and the schema compilation code.